Aiko manages the front desk of a dental practice and has been asked to try an automated helper for routine patient questions about opening hours and directions. She has found a tool that works inside Claude, but the practice has never used the vendor, and she wonders whether she needs an existing login before she can begin.

The tool is Quickchat AI, a plugin in the Claude marketplace for building a customer support AI Agent from a website. Its listing explains what happens at the start: "Sign in to Quickchat, or create a free account, when you first connect." Someone who already has a Quickchat account signs in with it, and someone who has none creates a free account at that point. Since the practice has no account yet, Aiko takes the second route when she first connects the plugin.